**An invalid `crossSessionInbound` value in Claude Code managed settings**

`crossSessionInbound` accepts `"accept"`, `"hold"`, or `"refuse"`. When managed settings set it to something else, such as the typo `"reject"`, Claude Code treats the value as `refuse`, the most restrictive of the three. The warning then says that cross-session messages are turned away until an administrator fixes it. If the warning names managed settings, ask the administrator to correct the value.